**Design note: one custom Agent Skill on three surfaces**

*Context.* Our engineering group wants its incident response Skill to be usable from the Claude API, from claude.ai, and from Claude Code. An Agent Skill is a directory made of `SKILL.md` and any bundled files, and a surface is one of the products in which it can be used.

*Constraint.* Custom Skills do not sync between surfaces. Uploading one to the API does not make it appear on claude.ai or in Claude Code, and the reverse is also true. Every surface needs its own upload and its own management. Within the API, the reach of an upload is the workspace: all members of that workspace can use a Skill uploaded through the Skills API. Claude Models on Google Cloud (Anthropic managed) handles sharing differently, so that statement should not be assumed there.

*Decision.* Git holds the only authoritative copy of the Skill's files. Each Skill directory becomes a tracked folder, which gives us change history, pull request review, and a way to roll back. We build and run our own synchronization process that delivers the approved files to each surface, because keeping the surfaces consistent is the deploying organization's job.

*Integrity.* Commits to the Skill repository are signed so that provenance is ensured. After a Skill passes review we compute its checksum, and the deployment step verifies that checksum.

*Consequence.* Edits start in the repository. A change uploaded to a single surface would leave the other two on older content.